**My summaries from Claude come out differently every time. Someone said to "use multi-shot." What does that mean for summarizing contracts?**

Multi-shot prompting, also called few-shot prompting, means putting worked examples into the prompt. The Claude Cookbook guide "Summarization with Claude" (published August 7, 2024) applies it to legal documents by adding three pairs to the request, each made of an original document and a finished summary of that document. Its example runs in Python against `claude-sonnet-5-5` through the Messages API.

Those three pairs can help the model understand what sort of summary you are after, and they bring some structure to output that a bare "summarize this" request leaves loose. The core instruction to summarize in bullet points stays the same; the examples are appended to it.